Everything behind an astronomy club's stargazing-forecast bot lives in version control, and its volunteer developer dislikes creating anything by hand. The pipeline he wants still needs a machine identity, a trusted token source, and a policy connecting the two before it can run.

On the Claude API those three pieces are a service account, a federation issuer, and a federation rule, and the Anthropic Terraform provider can create them all. He does this one time from his own terminal, signed in as an organization admin:

```bash
ant auth login --profile admin --scope org:admin
terraform apply
```

The configuration he applies holds `anthropic_service_account`, `anthropic_federation_issuer`, and `anthropic_federation_rule` resources, as the provider's `organization/federated-ci` example does. Afterward the pipeline authenticates with the new rule through a federation profile. The login leaves `admin` as his active profile, and `ant profile activate default` switches back.